**Q: Out of habit I tack "8K, sharp focus, studio quality" onto every image prompt. Should that go on a QuickDesign avatar edit for a creator ad too?**

No. For UGC (user-generated content) avatar edits, the QuickDesign skill tells Claude not to add quality-upgrade words. Its list covers "photo-realistic", "high-resolution", "8K", "high definition", "studio quality", "professional photography", "sharp focus", "perfect lighting" and "magazine cover quality". The skill says to anchor the look of the uploaded photo, labeled `@Image1`, with phrases like these:

```
Match the lighting, grain, and casual phone-selfie quality of @Image1 exactly
```

```
Preserve the existing photographic quality and color cast of @Image1
```

Its reasoning is that `nano-banana-2` tends to polish an image on regeneration, which removes the authenticity a UGC ad depends on.